**Q: Do Claude Code background sessions always open a pull request? And how do I know where the work ended up when one finishes?**

Not always. Claude Code 2.1.221, released August 4, 2026, changed how background sessions handle git in four ways. They commit and push in order to preserve their work. They open a draft PR only when the task calls for one. They follow the git instructions in your CLAUDE.md file, so that is the place to write your git conventions. Finally, they always end by reporting where the work lives, which answers your second question: read the session's closing report to find the result, whether or not a draft PR was opened.